While retiring a pilot, a developer of a ski resort's staff-scheduling helper tries to unlink the company's bucket from a Claude workspace. The response complains that `inference_data_privacy` isn't a valid field, and he starts hunting for a typo.

Spelling is probably fine. He is sending the Admin API detach request for External Storage, the customer-owned storage that works with Enterprise Frontier Safeguards (EFS). EFS is in beta, and its setup requests need the beta header. When the header is absent, the attach and detach requests answer with this invalid-field message, a different error from the one that the other setup requests return.

He should add the beta header and resend. Should the same message come back when the header is present and the organization has EFS access, the next step is to contact the Anthropic account team.